A hackathon team has one evening to get a working browser video call into their demo. They need the shortest path from an empty file to a face on the screen.

The Zoom plugin's video-sdk/web skill gives a quick start for the Zoom Video SDK for Web, in a fixed order:

```javascript
import ZoomVideo from '@zoom/videosdk';

const client = ZoomVideo.createClient();
await client.init('en-US', 'Global', { patchJsMedia: true });
await client.join(topic, signature, userName, password);
const stream = client.getMediaStream();
await stream.startVideo();
await stream.startAudio();
const videoElement = await stream.attachVideo(userId, VideoQuality.Video_360P);
document.getElementById('video-container').appendChild(videoElement);
```

`createClient()` is a singleton, meaning repeated calls return the same instance. The team creates the client, initializes it, joins the session, gets the media stream only after the join, starts video and audio, and finally attaches the video to the DOM. `VideoQuality` is also imported from `@zoom/videosdk`.